A weighted sales pipeline smaller than one month's revenue target, a ratio under 1x, is rated red. Between 1x and 2x the rating is yellow, and at least twice the target earns green. The monthly target itself should be confirmed with the business owner. This ratio is called pipeline coverage in the business-pulse skill, one of the skills in Anthropic's Small Business plugin.